"Orchestrates complex multi-environment deployments with rollback capabilities and health monitoring" is the one-line `description` of an example agent. The only other frontmatter field in that file is a `capabilities` list, and everything else, namely expertise, orchestration process and integrations, is written as Markdown below the YAML header:

```markdown
---
description: Orchestrates complex multi-environment deployments with rollback capabilities and health monitoring
capabilities:
  - Plan and execute multi-stage deployments
---

# Deployment Orchestrator Agent
```

This excerpt shows only the first of five capabilities. The file is `agents/orchestration/deployment-orchestrator.md` in the sample `enterprise-devops` Claude Code plugin, part of Anthropic's plugin-dev plugin.